Windsor.ai for Paid Media, a Claude marketplace plugin for ad campaigns, is also used to diagnose problems in existing accounts, according to its listing. People use it to find search terms that waste spend and add them as negative keywords. They also use it to see why a campaign is limited by budget or why an ad is not running, and to spot tired creatives from frequency.